**Q: Our team maintained a separate eval for a subagent that is now being folded into the main agent. What happens to that eval under the single-agent-loop-kit?**

It stays in use. In Anthropic's single-agent-loop-kit, folding turns a subagent's knowledge into a skill and its API calls into tools that the main agent calls directly. If the subagent had its own eval, you point that eval at the main agent and keep it next to the skill. From then on it is the skill's eval, and the owning team keeps running it. This matches the kit's split of ownership, in which one small team owns the system prompt and the shared eval while each domain team owns its skills.